**System prompt and system card: two names, two hosts**

"System prompt" and "system card" differ by one word, yet for Claude Opus 5.5 they are separate documents on separate sites.

- System prompt: the prompt used on claude.ai and the Claude apps, kept in the platform.claude.com release notes at https://platform.claude.com/docs/en/release-notes/system-prompts/claude-opus-5-5.
- System card: safety evaluations and deployment decisions, kept on www.anthropic.com at https://www.anthropic.com/claude-opus-5-5-system-card.

The hostname alone is enough to tell which of the two a link opens.